**Worked example: a scheduled run produces no report**

Suppose an engineer has set up the Sentry triage quickstart for Claude Managed Agents (`managed-agents/sentry` in anthropics/claude-quickstarts). `deploy.py` created the cron schedule through `deployments.create`; for an existing deployment the same script calls `update` to re-pin it. One morning, after an edit to the agent file, no `TRIAGE_REPORT.md` appears.

The engineer starts with `runs.py`, which shows run history and failures, and then reproduces the problem with a manual trigger that streams the session and downloads any report:

```bash
uv run python run_now.py
```

**Case 1: the session is parked.** `ant apply` published a new agent version, and a tool permission drifted back to the platform default. A scheduled run has no one to answer an `always_ask` prompt, so the session waits instead of writing the report. In the Managed Agents Console, the engineer checks that the four Sentry MCP tools are enabled with **always allow** and the rest are disabled. The quickstart advises this check after each new version.

**Case 2: authentication fails.** The engineer probes the vault credential, which can be done at any time:

```bash
ant beta:vaults:credentials mcp-oauth-validate \
  --vault-id <vault-id> --credential-id <credential-id>
```

It answers `valid`, `invalid` or `unknown` and names the failing refresh or MCP step. One possible cause is an organization that rejects OAuth tokens bound to a user. The symptoms of that rejection are `mcp_authentication_failed_error` on the session, a 403 from Sentry within the MCP tool results, or an `invalid` verdict from this probe when `oauth_setup.py` runs it immediately after saving the credential.